**What calls exist for handling workspaces themselves, and which one retires a workspace we no longer use?**

The Claude API's beta Organization endpoints offer five operations on workspaces:

```
GET  /v1/organizations/workspaces
POST /v1/organizations/workspaces
GET  /v1/organizations/workspaces/{workspace_id}
POST /v1/organizations/workspaces/{workspace_id}
POST /v1/organizations/workspaces/{workspace_id}/archive
```

In order, these are List Workspaces, Create Workspace, Get Workspace, Update Workspace and Archive Workspace. Listing and creating share the collection path, while getting and updating share the path that ends in a workspace ID. For a workspace you have finished with, use Archive Workspace, which is a `POST` to the workspace's `/archive` path. Updates also use `POST`.